# Briefing: preparing a large Zoom webinar embedded with the Meeting SDK

**Audience:** developers who embed Zoom webinars in their own apps. The recommendations come from the Meeting SDK webinars reference in the Zoom plugin, the partner-built Claude plugin kept in `anthropics/knowledge-work-plugins`.

**Four recommended practices for large webinars**

1. Disable attendee video. Webinars already do this by default.
2. Use Q&A instead of chat, since it is more organized for large audiences.
3. Pre-register attendees, which gives better tracking and control.
4. Test with a practice session to verify the setup before going live.

**The practice session**

A practice session is a run that hosts can hold before the webinar starts, and attendees are not yet able to join while it lasts. The app can tell the two states apart by listening to one event on the SDK `client`.

```javascript
client.on('meeting-status-changed', (payload) => {
  if (payload.status === 'practice') {
    console.log('In practice session - attendees cannot join yet');
  } else if (payload.status === 'webinar') {
    console.log('Webinar is live');
  }
});
```

A status of `'practice'` identifies the practice session, and `'webinar'` identifies the live webinar.

**What each role should see**

The reference advises matching the interface to the participant's role.

| Role | Recommended interface |
|---|---|
| `attendee` | Video controls hidden, because attendees can't send video; Q&A panel and raise-hand button shown; unmute button disabled until promotion |
| `panelist` or `host` | Full controls |